**Q: A filing shows ¥ on every figure. That means yen, right?**

Not necessarily. In the table of common currency indicators in the SEC filings reference of Anthropic's 3-statement-model skill (model-builder plugin, anthropics/financial-services), ¥ appears twice: with JPY for the Japanese Yen, and with CNY or RMB for the Chinese Yuan. The symbol alone doesn't settle it. The reference identifies the reporting currency from the cover page or header, the statement headers and Note 1.

The other indicators in the table are $ or USD for the US Dollar, € or EUR for the Euro, £ or GBP for the British Pound, CHF for the Swiss Franc, and CAD or C$ for the Canadian Dollar.